An AI agent that needs to work with incident management, on-call and reliability data held in the Rootly platform can reach it through a connector offered in the Claude marketplace. Those three kinds of data are the ones that its one-line summary names. The connector goes by the same name as the platform, Rootly, and its page is found at claude.com/marketplace/plugins/rootly-connector.